Looking up one CA certificate on a tunnel with the Anthropic Terraform provider requires two identifiers, and neither can be omitted. You need the tunnel's ID, which begins with `tnl_`, and the certificate's ID, which begins with `tcrt_`. They go in as strings under `tunnel_id` and `certificate_id`, the two required arguments of the `anthropic_beta_tunnel_certificate` data source.

```hcl
data "anthropic_beta_tunnel_certificate" "example" {
  tunnel_id      = "tnl_..."
  certificate_id = "tcrt_..."
}
```